**Q: Claude Code warns that our managed settings have invalid entries and mentions hooks. Are those hooks running in the meantime?**

The ones that the warning covers are not. The text is:

```
Managed settings contain invalid entries, including PreToolUse/PermissionRequest hooks that are NOT loaded; fix or remove each entry:
```

Among the invalid entries in your organization's managed settings are `PreToolUse` or `PermissionRequest` hooks, and Claude Code has not loaded them. Go through the entries that the warning lists and deal with each one, either by correcting it or by deleting it from the managed settings.